Modify Your Claude Code Desktop by MakeBox is a plugin listed in the Claude marketplace. It changes how Claude Code looks inside the Claude desktop app. A person can pick from 39 themes that come with moving backgrounds, or can put together a design of their own using their colors, logo, sound, buttons and links.